**`install_count` in Get Plugin Usage**

`install_count` appears on each row returned by the Claude API's beta Get Plugin Usage endpoint, `GET /v1/organizations/analytics/plugins`, and its type is number or null. It gives the number of distinct users who installed the plugin on the requested day, so it counts people, not install events. When `starting_date` enables date-range mode, the value covers the requested window and is recomputed as an exact distinct count, never a sum of the per-day values.